**Approved criteria: applying, recording and marking**

Eligibility criteria that Anthropic approved in writing let a company on Claude Platform assess its own customers ("end customers") for zero data retention (ZDR). Apply the criteria to each end customer, and record the criteria, the date and the result. When marking end customers who meet them, set the type to `policy`. Check the remaining end customers against Anthropic's eligibility list too. A company without approved criteria gets the list instead.